**Q: How much traffic can I send to Zoom's Contact Center API before I get throttled?**

It depends on your plan and on the category of the endpoint you call. For the Zoom Contact Center API, the rate limiting guide in the Zoom plugin (Anthropic's knowledge-work-plugins repository) lists Light at 20/sec, Medium at 10/sec and Heavy at 5/sec with 15,000/day on Pro. On Business+, it lists Light at 40/sec, Medium at 20/sec and Heavy at 10/sec with 30,000/day.

The daily figure on the Heavy row is not reserved for Heavy calls, because the guide says it is shared with Resource-Intensive APIs. Business+ refers to Business, Education, Enterprise and Partners accounts.